The ORTEX plugin for Claude is made up of one connector and two skills. The connector is named Ortex and connects to `mcp.ortex.com`. The skills are `get-started`, which introduces the plugin, and `ortex-short-analysis`, which is a methodology for reading short interest and related signals using ORTEX data. These three items are what the Claude marketplace listing shows under "What's included".